**Workspace lists on telemetry destinations in the Claude API**

A telemetry destination in the Claude API receives spans from an organization's workspaces, and its `workspaces` setting decides which workspaces it covers. When `workspaces.type` is `include` or `exclude`, the destination keeps a workspace list. The beta endpoint Add a Telemetry Destination Workspace puts one workspace on that list per call:

```
POST /v1/organizations/telemetry_destinations/{destination_id}/workspaces/{workspace_id}
```

What an addition does depends entirely on the list type. With an `include` list, the added workspace's spans begin flowing to the destination. With an `exclude` list, the same call has the opposite result, and the workspace's spans stop reaching the destination. The word "add" in the endpoint's name refers to the list, not to the destination's coverage.

The entry that the call returns, a `BetaTelemetryDestinationWorkspace` object, is read the same way. An entry on an `include` list says that the destination covers that workspace. An entry on an `exclude` list says that the destination covers every workspace except that one.

Two boundaries apply. First, a single list holds no more than 1,000 workspaces. Second, a destination whose `workspaces.type` is `all` keeps no list, so there is nothing to add to, and the API answers the request with a 400. The way to change the coverage of an `all` destination is to update the destination's `workspaces`.